The Cross-App Access directory on oauth.net, at https://oauth.net/cross-app-access/, is a community-maintained list of ID-JAG implementations. An ID-JAG (Identity Assertion JWT Authorization Grant) is the token used in MCP Enterprise-Managed Authorization: the enterprise identity provider issues it and the MCP server's authorization server accepts it. The directory also covers requesting applications.